After tidying up his home directory on the lab's compute server, a graduate student tries to pick up an analysis conversation from last week. Claude Desktop answers with `That session's file is missing or didn't pass a safety check.`

This is an error from `/resume` in a Claude Desktop SSH remote session, shown when the selected Claude Code session can't be continued. The wording covers two possibilities, so the fix has two checks, and both happen on the host. First, confirm that the session's file exists under `~/.claude/projects`, since a cleanup like his could have removed it. Second, if the file is there, check its owner and its mode, meaning its permission bits. A file written as root by `sudo claude`, or one with mode `0664`, is the kind of ownership or mode problem that stops a resume.